`public_url`, in a Cloud Run deployment of the Claude apps gateway, should hold the `https://` origin of an internal load balancer. The reason is that `/login` rejects public addresses, and the `*.run.app` URL of a Cloud Run service resolves to a public address. One exception exists: the Cloud Run URL is usable when `*.run.app` resolves privately on your network, through Private Service Connect and a Cloud DNS private zone.